"Controlling Cost and Maximizing Value: Guidance for Enterprise Admins", Anthropic's webinar on Claude Enterprise cost controls, lists understanding the bill first among the things attendees learn. It names two drivers of a Claude Enterprise bill: the tokens used and the model doing the work. The session then moves on to tracking and reporting spend, controlling it, and proving value.